**Q: We pinned our IAM grant to one Claude Tag channel's agent subject, so only that channel can use it, right? The channel is public and we just shared it inside our Enterprise Grid.**

Not anymore. After a public channel is shared inside your Enterprise Grid, other Claude Tag sessions can use its agent ID, such as sessions in other public channels shared the same way. A federated agent access rule pinned to that agent's subject (the identity-token value that names the agent) accepts tokens from all of those sessions. That holds for any rule that lists the subject, including a trust policy, attribute condition, IAM grant, VPC Service Controls rule, gateway, or authorization server. Don't treat a shared public channel's subject as identifying that one channel.